Claude Desktop 20.12914.0 or later lets automatic import, the migration of users' work into an Enterprise Admin Console organization, carry over certain tool choices. These are users' choices to turn off tools and connectors, or to have Claude ask before it uses a tool. The choices don't carry over to a connector that has a different name in the organization. On some earlier versions, these tools are on again after the move.